The team behind a contract-review service has just received Anthropic's approval for its first law firm customer under Enterprise Frontier Safeguards (EFS). Their backend still calls the Claude API identically for every firm, naming the firm only in an internal database column.

A platform offering EFS must identify the customer on each call. The user profile is the record that the platform holds on Claude Platform for one customer, and its ID goes in the `anthropic-user-profile-id` header of every request made for that customer. The request also has to travel through the workspace that fits the customer. For example, when the platform holds the customer's bucket, that is the workspace with EFS on.

Because this firm is the service's first EFS customer, the team verifies the setup before sending any real contracts.